Above $250K, a non-recurring or manual journal entry goes to the CFO or VP Finance. Between $50K and $250K the approver is the controller, and below $50K it is the accounting manager. These dollar figures are typical values that each organization should replace with thresholds suited to its materiality and risk tolerance. They come from the approval matrix in `journal-entry-prep`, a skill in the finance plugin of Anthropic's knowledge-work-plugins repository.